A retired engineer tinkering on an old desktop has confirmed that Claude Code prints `Illegal instruction` whenever he runs `claude`. He has been searching forums for a flag or trick that makes the program start, and he would also like to tell someone about the problem.

No native-binary workaround exists for this Claude Code error, which appears when the binary uses CPU instructions the processor doesn't support. Alternative install methods download that same binary and don't help. The place to follow progress is issue #50384 in the anthropics/claude-code GitHub repository, at https://github.com/anthropics/claude-code/issues/50384.

When he reports his case, he should include his CPU model. On Linux, this command prints it:

```bash
grep -m1 "model name" /proc/cpuinfo
```

On macOS, the equivalent is:

```bash
sysctl -n machdep.cpu.brand_string
```